Someone who wants to create Snapchat ads, manage them and report on them while working in Claude can find a plugin for those three jobs in the Claude marketplace. It is called Snapchat Ads by Markifact. The listing sums up its scope in a single line: "Create, manage and report on Snapchat Ads in Claude."